Order matters when a Swift developer picks a Claude model for an app on Apple's Foundation Models framework: look into how data retention relates to the candidate models first, and choose afterward. That check is called for when the plan is to release the app with App Attest, one of the two shipping setups alongside a proxy on your own back end. The advice concerns apps built with the beta package Claude for Foundation Models.